A transactional lawyer who spends her days on share purchase agreements worries that asking for tool suggestions will bring back courtroom aids she will never open, or things she set up months ago.

The related-skills-surfacer skill in the legal-builder-hub plugin, from Anthropic's claude-for-legal repository, filters against both problems. It takes a description of what the user was just doing and looks for community skills in the registry that meet three criteria. The first is keyword overlap between the task and the skill descriptions. The second is fit with the practice profile stored in the hub's configuration, and the skill's own example is "don't suggest litigation skills to a transactional lawyer". The third is that the skill is not already installed. In her case, a suggestion would need to share terms with her deal work, suit her practice, and be new to her setup.